**`BetaSystemMessageParam` owns `ClearAt` and `OutputConfig` (Claude API, C# v13 and Go v2)**

`BetaSystemMessageParam`, the beta type for system messages, is where `ClearAt` and `OutputConfig` are defined in the C# SDK v13 and the Go SDK v2. `BetaMessageParam` is a union of three role types in these versions and doesn't define the two fields. Go carries one more edit: the type formerly called `BetaMessageParamClearAt`, along with its constants, now has names that start with `BetaSystemMessageParamClearAt`.